# Questions and answers: Microsoft Graph permissions for the Microsoft 365 connector

*What can Claude do through the Microsoft 365 connector in Claude for Government?*

Claude Desktop can search and read Outlook mail, calendar entries, and OneDrive and SharePoint files, and it can read Teams chats. Sending mail, changing calendar events, creating or replacing files, and posting in Teams depend on the write permissions that an administrator chooses.

*Which permissions are selected to begin with?*

The **Access** field of the **Microsoft 365** card on the Config page has eight Default permissions pre-selected:

- `Mail.Read` and `Mail.Read.Shared`
- `Calendars.Read` and `Calendars.Read.Shared`
- `Files.Read.All` and `Sites.Read.All`
- `Chat.Read` and `OnlineMeetings.Read`

*Is selecting a permission under Access enough?*

No. Each permission selected there must also be added to the Microsoft Entra application under **API permissions**, as a Microsoft Graph delegated permission, and approved.

*Are any permissions needed no matter what Access contains?*

Two are. The connector always requests `User.Read` and `offline_access` at sign-in. In the Entra permission list, `User.Read` is found under **User** and `offline_access` under **OpenId permissions**.

*Does `Files.Read.All` let Claude read every file in the tenant?*

It does not. A delegated permission lets the application act on behalf of the signed-in member, within what that member can already do. Claude can read the files that this member is able to open and nothing beyond them. Since every member signs in individually, the agency's Microsoft 365 permissions, sharing rules, and Conditional Access policies continue to apply as they are.